`sources` is the member of a workspace object that says which settings level each value in `settings` comes from. It appears in responses from List Slack Workspaces (`GET /v1/organizations/claude_tag/slack_workspaces`), a method of the Claude API's beta Claude Tag API. Its six keys match those of `settings`: `enabled`, `environment_id`, `guest_policy`, `instructions`, `model` and `reply_mode`. `instructions` is an array of source objects, and each other key is one source object or null.

```json
"model": {
  "slack_channel_id": "slack_channel_id",
  "type": "slack_channel"
}
```